**Q: Could an author game the PR review crew's approval count by pushing until it asks for fewer people?**

Ordinary pushes can't do that, but force pushes can. In the pull request review crew from anthropics/claude-quickstarts, a later push never lowers how many people must approve, so a push cannot undo a count that an earlier review asked for. A force push is different: it starts the count again. An author who force-pushes can therefore have the changes reviewed afresh, repeating until a run comes back clean. The crew's CI README states this gap openly and adds that the crew's hard gate does not close it either.